Reconciliation breaks when several asset classes share one inventory rule on Tres Finance. For that reason an organization with significant holdings in, say, both Ether and Ethena needs a separate inventory rule for each, never a single rule that lists both. The warning, and the principle that each significant asset class gets its own rule, appear among the lessons learned in `tres-erp-rule-suggestions`, the ERP rule mapping skill of the TRES Finance plugin for Claude Code.